A volunteer who maintains a community theater's website notices that the new season page has three top-level headings, vague subheadings such as "More", and photos with no text descriptions. She wants to know what to fix so the page is set up properly for search.

The on-page SEO checklist in the `content-creation` skill of Anthropic's marketing plugin (in the knowledge-work-plugins GitHub repository) addresses each problem. It calls for one H1, the top-level heading, per page, and that H1 should match or closely reflect the title tag. The H2 and H3 subheadings should be descriptive and should include secondary keywords where natural. Image alt text, the written description attached to a picture, should be descriptive and include a keyword where relevant.

Following the checklist, she would keep a single H1, rewrite "More" to say what follows it, and describe each photo, adding keywords only where they fit.